When the API stops accepting an `anthropic-beta` header value configured on a Terraform-managed memory, the fix is to correct the list of values and then run `terraform apply -refresh=false`. An edit to that list alone is applied as an in-place update. The listed values go out alongside the provider-level `betas` and `managed-agents-2026-04-01`, a value that is always sent. In the Anthropic Terraform provider, the list is the optional `betas` argument of `anthropic_beta_bedrock_memory`.